**The `description` field in Claude API tool definitions**

`description` is the plain text explanation in a tool definition, and making it extremely detailed is the most important factor in tool performance on the Claude API. It should cover four things: what the tool does, when it should and shouldn't be used, what each parameter means and how it changes the tool's behavior, and any important caveats or limitations. A good value for a `get_stock_price` tool reads:

```json
{
  "description": "Retrieves the current stock price for a given ticker symbol. The ticker symbol must be a valid symbol for a publicly traded company on a major US stock exchange like NYSE or NASDAQ. The tool will return the latest trade price in USD. It should be used when the user asks about the current or most recent price of a specific stock. It will not provide any other information about the stock or company."
}
```